**Q: My integration shows an account's Zoom Phone plans, so I'm going to call both List plan information and List calling plans. How many different OAuth scopes does that involve?**

One scope name serves both calls. These are the two Phone Plans endpoints in the Zoom plugin's granular scopes reference (`granular-scopes.md`, in Anthropic's knowledge-work-plugins repository), and they are listed with identical granular OAuth scopes:

```
phone:read:list_calling_plans:admin
phone:read:list_calling_plans:master
```

The resource is named `list_calling_plans` even for the List plan information endpoint, and the only variation between the two forms is the `:admin` or `:master` suffix.